A library consortium's dashboard is meant to hide columns for Claude products that nobody uses. The developer decides by checking whether each product's block exists on a record, and the result is a wide table that includes an Office Agent column full of zeros.

In the Claude Enterprise Analytics API, the per-product metric objects, such as the Office Agent or Cowork metrics on a user-activity record, are present on every record. An organization with no usage of a product gets zero counts in that object and never a `null` object. Presence therefore says nothing about use, and the dashboard should hide a column when its counts are zero across the records.

One product behaves differently. On deployments that do not offer Chat and Cowork unified, which brings Cowork's features into claude.ai chat, its fields are left out of the response, so code must tolerate a missing `chat_cowork_unified_metrics`.